**Why a breakpoint on the last tool skips the system prompt**

A developer who puts `"cache_control": {"type": "ephemeral"}` only on the final tool definition of a Claude request will find the tool definitions cached, while the system prompt and the messages are not. The reason is position. Behind the scenes, Claude receives the request's parts joined in a specific sequence of tools, system prompt and messages, and a prompt caching breakpoint covers only what lies up to it. This fixed tools, system, messages sequence is the cache ordering that governs how breakpoints behave.